An orchestra is not ready to have Claude answering in its Slack workspace until the season ends. Its developer reasons that the safest configuration says nothing at all about whether Claude is active.

In Claude Tag, the default runs the other way: Claude is on when no settings level sets `enabled`. Terraform also clears `enabled` when it is left out of `settings`. A stored `false` would therefore be wiped, and Claude would turn on unless the inherited value is `false`. The off state has to be written explicitly:

```hcl
resource "anthropic_beta_claude_tag_slack_workspace" "orchestra" {
  id = var.workspace_id # the slws_ Claude Tag ID
  settings = {
    enabled = false
  }
}
```

The channel resource follows the same rule. This block still clears `instructions`, `model`, `environment_id` and `guest_policy`, so those need declaring too if their values matter. The Claude Tag API is in beta for Claude Enterprise organizations only.